# Planning memo: why this rollout needs a maintenance window

**Scope:** one Helm install of the Claude Enterprise MCP tunnel stack, running a single replica at the tunnel client limit.

**The constraint.** An install that must stay at the tunnel client limit needs a rollout strategy in which the old pod stops before the new pod starts. We will add `strategy` beneath the `gateway` key that `values.yaml` already has, and then apply the change:

```yaml
gateway:
  drainSeconds: 180
  strategy:
    type: RollingUpdate
    rollingUpdate: {maxSurge: 0, maxUnavailable: 1}
```

**The cost.** With this strategy and only one replica, the cluster has no tunnel connection while a rollout is in progress. Should the new pod fail to connect, the outage continues. An engineer will therefore watch each rollout until the replacement pod is connected.

**Calls in flight.** `gateway.drainSeconds` is the time that a stopping tunnel client gives its open calls to end. The chart defaults to 60 seconds and allows at most 300. Some of our calls run longer than a minute, so we chose 180. A proposal for 600 was rejected because it is above the maximum.

**An open item.** Nobody on the team can find the chart digest from the original install. Two remedies exist: find the installed version and its digest in the MCP tunnel releases, or upgrade to a new release. We prefer the lookup for this window, so that the strategy change and a version change don't land together.